**Q: What happens when the proposal-builder skill can't find one of my Zoom calls? I don't want it assuming nothing was said.**

The skill, part of Anthropic's Small Business plugin, lists Zoom's limits in its discovery extraction reference so that a missing transcript is not mistaken for an empty call. Zoom access is read-only. It reaches only meetings that you, the owner, hosted or attended. A recordings list covers a one-month range per call, so older history needs a second, earlier request.

When a meeting can't be reached, Claude is told to say which meeting it is and ask you for the recording or your notes. The rule is firm: "never build a proposal on a call you could not read."